**Q: What could a script actually change if I grant it `write:claude_code_managed_settings`? Want the list before approving.**

Through the beta Claude Code Managed Settings API, an Enterprise Admin API key with that scope can make three kinds of change:

* **Application mode:** switch managed settings between organization-wide and by group, and change the group order.
* **Group settings:** create, replace, and delete each group's settings.
* **Defaults:** set, replace, and clear the default settings for everyone else.

Every change is confined to the organization the key was created in. The scope doesn't let the script read current values; that requires `read:claude_code_managed_settings`.